What a developer is building decides which Zoom OAuth flow fits. A Team Chat bot uses the Chatbot flow, which exists for that case alone. A device with no browser uses Device Flow. A SaaS product that Zoom users grant access to needs User OAuth, while backend automation against one's own account calls for Server-to-Server (S2S) OAuth. This four-way choice comes from the zoom-oauth skill, part of the partner-built Zoom plugin in the anthropics/knowledge-work-plugins repository on GitHub, which says it is based on Zoom OAuth API v2 (2024+).